**`BetaContainerSkill` in the Anthropic C# SDK**

`BetaContainerSkill` is the beta Messages type for a container skill reference, with the properties `SkillID`, `Type` and `Version`. It received this name in version 12.44.0 (2026-08-27) of the Anthropic C# SDK, having previously been `Anthropic.Models.Beta.Messages.BetaSkill`.

```text
Anthropic.Models.Beta.Messages.BetaSkill -> BetaContainerSkill
BetaSkillParams                          -> BetaSkillParams (unchanged)
```

The rename did not extend to the request side, where `BetaSkillParams` stayed as it was.